**Why some staff must approve a script before search works**

Fatima rolled out web search in Claude Desktop on 3P (third-party) to a hospital group's administrative staff. Employees whose settings come from an MDM profile were searching at once. Contractors, whose settings are returned by a bootstrap server at an address that device management did not set, found that the auth script did not apply until they approved it.

This is the consent rule for `headersHelper` (the script that prints the auth header) and `headersHelperArgs` (its arguments) in `managedMcpServers`. A value that a bootstrap server delivers applies only after the user approves it, unless machine-scoped device management set that server's address. The `trustBootstrapDelivery` key overrides that default.

A value set in an MDM profile, the local configuration file or the Enterprise Admin Console needs no approval. Fatima can move the two fields to one of those places, or set the bootstrap address through machine-scoped device management.